**Troubleshooting Claude Code: the wrong instruction files are in context**

CLAUDE.md files and the rule files in `.claude/rules/` give Claude persistent instructions. The entries below cover files that fail to load and files that load when you don't want them.

*Symptom: instructions in `/CLAUDE.md` have no effect in a session started in `/app`.*
Claude Code loads `CLAUDE.md` and `CLAUDE.local.md` at launch from the working directory and the directories above it, but its check of parent directories skips the filesystem root. Move the file to `/app/CLAUDE.md`.

*Symptom: Claude can open files in a directory passed with `--add-dir`, yet that directory's CLAUDE.md is missing from context.*
That is the default behavior. The `--add-dir` flag grants access to directories outside the main working directory without loading their CLAUDE.md files. Loading them requires the `CLAUDE_CODE_ADDITIONAL_DIRECTORIES_CLAUDE_MD` environment variable.

*Symptom: none of the project's `.claude/rules/` files load.*
Check how the session was started. Claude Code skips project rules if `project` is excluded from `--setting-sources`.

*Symptom: path-scoped or nested rules stopped loading after an update, with `project` excluded as before.*
Before Claude Code v2.1.211, rules that load on demand loaded even when `project` was excluded. That group includes path-scoped rules (those limited to matching files by a `paths` field) and rules in nested `.claude/rules/` directories. To get these rules back on v2.1.211 or later, stop excluding `project`.

*Symptom: instructions written by another team appear in your session.*
In a large monorepo, Claude Code can pick up other teams' CLAUDE.md files. Use the `claudeMdExcludes` setting to skip them.